To decrypt a self-hosted Claude Managed Agents database backup, an operator needs `age` 1.4.0 or later, the key file `cma-backup.agekey`, and the dump `cma_server-<old-version>.dump.age`. To start the release that the backup came from, the operator prepares that release's archive and settings and turns off idle cleanup. The existing database remains on disk until someone deletes it, so storage has to hold two databases. Creating, renaming and deleting databases on Kubernetes takes a database administrator login. Together these make up the prerequisites for a database restore.